**Q: Which systems can Claude for Manufacturing connect to, and will setup start pulling our orders once it finds one?**

The plugin has four supported connectors: Microsoft 365, Oracle NetSuite, Infor M3 and Autodesk Fusion. When you name one of them in the Systems step, the `onboarding` skill has Claude test it right then, to establish what is live, what is not, and what the connector actually returns for your account. Your orders are not pulled. The skill describes the test as "a reachability and shape check, not a data pull" and tells Claude not to pull business data during this step.